Oluwaseun is writing onboarding notes for interns who will test many different MCP servers. He notices that the row of tabs in the MCP Inspector web client changes from one server to the next, and he wants instructions that hold no matter what an intern connects to.

The tabs on display depend on the connected server, including the capabilities it reported. Two are always shown, so his notes can rely on them. **Servers** is the server list, where a user adds, edits, imports and connects servers and opens per-server settings. **Protocol** is the JSON-RPC transcript, showing the requests, responses and notifications. His notes can therefore tell interns to connect from Servers and then read the message exchange in Protocol.